**Harvey MCP server for Claude: how many tools, and what are they called?**

There are five, according to Harvey's page in the Claude marketplace:

- Ask Harvey
- Ask Harvey About Vault Project
- Ask Harvey With Knowledge Source
- List Vault Projects
- List Knowledge Sources

The three "Ask" tools line up with the three kinds of work that the Harvey MCP server supports: general legal inquiries, analysis over Vault projects, and research questions for select knowledge sources. The two "List" tools are discovery tools, which show the Vault projects and knowledge sources available for access.